An apprentice technician photographs a dark, oily gearbox housing and the fault code on the display, then asks what broke. One picture is blurred. The maker's manual is in the plant's document library.

The breakdown-diagnosis skill in Anthropic's Claude for Manufacturing plugin reads photos for visible damage, leaks, wear, part numbers on the failed component and readings on the machine's own display. Claude is told to describe what is visible and never assert a diagnosis from an unclear image, so the blurred shot cannot carry a conclusion. The next step matches the fault code and symptom to the manufacturer's troubleshooting tree and cites the page, which the apprentice can then open. The skill holds that a manufacturer's stated tolerance beats an inference.